# Troubleshooting: `404` when deleting an RBAC Group's Claude Code managed settings

**Symptom.** A call to `DELETE /v1/organizations/claude_code/managed_settings/rbac_groups/{rbac_group_id}` comes back with HTTP `404`. The endpoint belongs to the Claude Code Managed Settings API, a beta offered to Claude Enterprise organizations only.

**First step.** Read the response body as well as the status. This endpoint reports its specific error code in the field `error.details.error_code`. It can also return the general HTTP errors that apply to any method, and a `404` has several possible causes.

**Cause 1: the group has nothing to delete.** When `error.details.error_code` is `rbac_group_managed_settings_not_found`, the RBAC Group named in the path has no Claude Code managed settings.

**Cause 2: an earlier attempt already worked.** A write to this API that returns `503` may still have applied, and sending it again is safe. If your first delete returned `503` and the retry returned `404` with `rbac_group_managed_settings_not_found`, the group's settings are gone and no further call is needed.

**Cause 3: the beta header is missing.** Each request has to carry this header, and a request that lacks it receives `404`:

```
anthropic-beta: ce-claude-code-managed-settings-2026-10-06
```

Add the header exactly as written and send the request again.

**Cause 4: the organization is not enabled for the beta.** Such an organization receives `404` as well, even when the header is present.